**Anthropic Terraform provider 0.2.0: string settings became objects**

Anthropic Terraform provider 0.2.0, released 2026-12-15, made a breaking change: settings that were strings are written as objects. The name inside the braces is the old value, in lower case.

```hcl
# 0.1.0
effort            = "high"
permission_policy = "always_ask"

# 0.2.0
effort            = { high = {} }
permission_policy = { always_ask = {} }
```

Until a 0.1.0 configuration is edited this way, `validate` and `plan` say "object required, but have string".